When an answer is inferred from raw recordings, it has to be worked out again each time the question is asked. Reading it from structured fields avoids that repeated derivation and yields a result that is sourced and consistent. This is the argument Claap puts forward for its Claude marketplace plugin, which draws Claude's sales answers from the structured AI fields Claap maintains.